Before a veterinary clinic's booking system goes live, the product owner asks the developer a plain question: is the button that lets pet owners log in with their Claude account stable enough to be the front door for every appointment?

The developer should report the feature's status accurately. Signing in with Claude is a Beta Service, which means it is prerelease software. It is provided under the customer's agreement with Anthropic, such as the Commercial Terms of Service, and under the Service Specific Terms. While the beta lasts, its endpoints, its parameters and its behavior can all change, and it might not be suitable for production use. The clinic's launch decision needs to account for that, because login code written against today's endpoints and parameters may need revision during the beta.